Three weeks into a job at a logistics company, Mei is asked why deliveries in one region are running late. She doesn't know which team holds the relevant figures, and she suspects the first answer will only raise more questions.

The Sigma connector for Claude covers each part of her problem. It lets users search across their organization for relevant data, so she can begin without knowing where the delivery figures are kept. It also lets users iterate on complex questions, which means she can refine what she asks as results come back. A third option is to kick off an agentic workflow, a task carried out by an agent, by calling a Sigma agent. The connector's tools include `search`, `query` and `call_agent`, and she works with Sigma directly from the Claude interface.